# Prompt review: two pipeline requests for Claude Tag

A sales manager drafted two Slack messages for Claude Tag, which pulls deal records into a channel through a required Go-to-market connection such as Salesforce, HubSpot or Gong. A deal is a sales prospect tracked in a CRM. Both drafts leave out something useful.

## Draft 1: stalled deals

```text
@Claude which deals are stuck in stage 3?
```

**Comment:** This asks for names only. The actionable half of a stalled-deals prompt is the time each deal has spent in its stage, since that aging tells the team which deal to work first.

**Revised:**

```text
@Claude which deals are stuck in stage 3, and how long has each been there?
```

With this wording, the reply lists the deals stuck at the named stage together with how long each one has been sitting there.

## Draft 2: weekly digest

```text
@Claude every Monday at 9am, post a pipeline digest.
```

**Comment:** The schedule is clear, but the contents are not specified. Spell out three items: what moved, what is stuck and what is coming due. Naming them makes the digest read the same way every Monday.

**Revised:**

```text
@Claude every Monday at 9am, post a pipeline digest: deals that moved stage last week, deals stalled more than two weeks, and renewals due in the next 30 days.
```

The manager sends this message once. It establishes a standing digest that Claude Tag posts to the team channel every Monday, and the scheduled work can be listed or cancelled later.